**I keep hearing about project tags for Claude Enterprise. How do I tell whether we actually need them?**

Project tags, a beta feature, are labels such as `cost_code` = `CC-4410` placed on claude.ai projects so that reports can group usage and cost. Setting them through the Admin API suits four situations:

- You bill Claude spend back to a cost center, a client-matter number or some other code.
- You want a single total covering several projects.
- Your codes live in another system, and claude.ai should mirror it.
- You have more projects than anyone could reasonably tag by hand in claude.ai.

A firm that charges each department for its Claude use matches the first case, and if those department codes come from an accounting system, it matches the third too.